**`created_at[gte]` and `created_at[lte]`**

`created_at[gte]` and `created_at[lte]` are optional query parameters of List Memory Stores (Amazon Bedrock), a beta Claude API endpoint. Each takes a string in date-time format. `created_at[gte]` keeps only memory stores created at or after the given time, with that time itself included. `created_at[lte]` keeps only stores created at or before the given time.

```
GET /anthropic/v1/memory_stores?created_at[gte]=2026-03-15T10:00:00Z
```

A store created at exactly `2026-03-15T10:00:00Z` matches this request.